**Fixed address or parameterized address: choosing an MCP resource type**

When data on a Model Context Protocol (MCP) server lives at one unchanging address, such as `docs://documents`, the URI needs no parameters, and the endpoint is called a direct resource. When part of the address varies, such as the ID of a particular document, the URI includes a parameter, as in `docs://documents/{doc_id}`, and the endpoint is called a templated resource. These are the two main kinds that an MCP server offers.